Oliver is building an internal digest that posts Claude model-setting changes to his IT team's channel. His first version says "setting changed" without saying for whom, so readers assume every change hit the entire company.

Three activities in the Claude Compliance API feed (`GET /v1/compliance/activities`) state their scope the same way: `org_model_default_updated`, `org_model_low_agentic_mode_updated` and `org_model_router_updated`. Each has `principal_type`, which is `"org"` for the whole organization, `"rbac_role"` for a single role, or `"unspecified"`. Each also has `principal_id`, the ID of the organization or role affected. One Python helper covers all three:

```python
def scope(activity):
    kind = activity["principal_type"]
    if kind == "org":
        return f"whole organization {activity['principal_id']}"
    if kind == "rbac_role":
        return f"role {activity['principal_id']}"
    return "unspecified scope"
```

Oliver's messages can now separate a one-role change from an organization-wide one.